`anthropic_enrollment` is the output of the `main.tf` that creates Enterprise Frontier Safeguards (EFS, beta) buckets on Google Cloud. Save the file next to the `module` folder, and take the organization ID from the Claude Console's organization settings.

```hcl
module "anthropic_cms" {
  source           = "./module/cms-setup"
  project_id       = "BUCKET_PROJECT_ID"
  anthropic_org_id = "YOUR_ANTHROPIC_ORGANIZATION_ID"
  contents         = "records_transcripts_cases"

  buckets = {
    us = {
      name           = "YOUR_BUCKET_US"
      location       = "us-west3"
      endpoint_group = "us"
    }
  }
}

output "anthropic_enrollment" { value = module.anthropic_cms.enrollment }
```

Apply it by running `gcloud auth application-default login`, `terraform init`, `terraform plan -out=efs.plan` and `terraform apply efs.plan`, in that order.